Connecting to Delivery Hero's payment APIs, order APIs and proprietary infrastructure definitions was the purpose of the built-in context planned for a new set of internal tools. These tools were to form a tool stack based on Claude and fitted to the company's own infrastructure. A dedicated team would supply it, as an effort in addition to the Herogen autonomous software delivery agent, and the person assembling that team was Vice President of Platform Rodrigue Schäfer.